The **Microsoft 365 features** card in the Claude for Government admin portal holds two settings for Claude for Microsoft 365, the add-in for Excel, Word, and PowerPoint. **Attach files to chat** lets members attach files by picking, dragging, or pasting them. **Accept all edits** lets members switch to a mode where Claude makes most edits to the open file without asking. Both are on by default, and turning off **Accept all edits** also turns off **Skip all permissions**.